**Working across apps, dictation and icon search in Claude for M365**

Working across apps, dictation, and icon search in PowerPoint are Claude Office add-in features that are available with a Claude account sign-in. They are not available through a third-party platform (Amazon Bedrock, Google Cloud Vertex AI, Microsoft Foundry or an LLM gateway), and the same limit applies to members of an organization that manages the add-in from the Enterprise Admin Console. On those paths, Claude in the PowerPoint add-in builds icons from shapes instead of searching for them. A team that needs a missing feature should ask its Claude admin which sign-in path fits the organization.